**Q: I've been looking at the ElevenLabs plugin for Claude, and I get that it handles the agents themselves. Does it also touch things like MCP servers, phone numbers or procedures?**

It lists tools for all three. The plugin connects Claude to an ElevenLabs workspace for building ElevenAgents voice and chat agents, and its Claude marketplace listing includes these five names:

```
agents_create_procedure
agents_compile_procedures
agents_create_mcp_server
agents_delete_mcp_server
agents_delete_phone_number
```

For procedures there is a create tool, `agents_create_procedure`, and a compile tool, `agents_compile_procedures`; note that the second name is plural. MCP servers are covered by `agents_create_mcp_server` and `agents_delete_mcp_server`. For phone numbers, the listing shows `agents_delete_phone_number`.